A ski-resort booking app has two Claude organizations. For the first, a nightly job already exports Compliance API activity to an archive. The second has never had the Compliance API switched on. The developer wants both to deliver records of Anthropic staff views and has drafted tickets for a new connector and new secrets.

For the first organization, neither ticket is needed. Once Anthropic enables Access Transparency, which is limited to eligible customers, `anthropic_access` activities appear in the existing Compliance API Activity Feed under the existing Compliance Access Key. No new endpoint or credentials are required, and current audit, export and SIEM (security event monitoring) integrations still apply.

The second organization has setup work to do: turn the Compliance API on and create a key to read the feed.